**Tracing Okta setup steps into a Claude API federation rule**

Several choices made in Okta reappear in the federation rule, the Anthropic resource that maps Okta tokens to a service account under Workload Identity Federation. One common Okta path has six steps. It is one way among others, its navigation depends on the org configuration and admin console version, and company guidance and security practices govern the real setup.

| Okta step | Trace in the rule |
|---|---|
| 1. Create an **API Services** app integration | Its Client ID becomes the token's `sub`, matched by `subject_prefix` |
| 2. Configure client authentication | None in the example |
| 3. Set the audience | `match.audience` |
| 4. Grant a scope | None in the example |
| 5. Create an access policy | None in the example |
| 6. Add custom claims (optional, **Claims** tab) | Matched instead through the `claims` map or a Common Expression Language (CEL) `condition` |

```json
{
  "name": "okta-pipeline",
  "issuer_id": "fdis_...",
  "match": {
    "subject_prefix": "0oa1b2c3d4e5f6g7h8i9",
    "audience": "https://api.anthropic.com"
  },
  "target": { "type": "service_account", "service_account_id": "svac_..." },
  "workspace_id": "wrkspc_...",
  "oauth_scope": "workspace:developer",
  "token_lifetime_seconds": 600
}
```

The remaining fields describe Anthropic's side: `issuer_id` points to the registered issuer, `target` to the service account and `workspace_id` to a workspace, while this example sets the `workspace:developer` scope and a 600-second lifetime.

To have the resources created through the Claude Console, open `platform.claude.com/keys/workload-identity`, click **Connect workload** and pick **Custom OIDC**. The wizard covers the issuer, the service account and the rule.